**Q: I'm new here and not an admin on my Mac. Claude Desktop (we use Claude for Government) popped up something about adding a "helper tool" and wants an administrator password. What do I do?**

That prompt comes from macOS, which can ask a user who is not an administrator for an administrator's credentials before a Claude Desktop update installs. The message reads **An update is ready to install. Claude is trying to add a new helper tool.** You can click **Cancel** and keep working, and you'll be asked again later.

On Claude Desktop 18.57950.0 or later, the app can first show **Claude needs an administrator to update** or **Update with admin password**. In that case macOS asks for the credentials after you start the update from there.